For a homework helper on iPad, a developer has begun sketching his own search client and a small sandbox for running calculations, so that answers can draw on the web and on computed results. Claude for Foundation Models, the beta Swift package for Apple's Foundation Models framework on the OS 27 betas, already exposes these abilities as server tools: web search, web fetch and code execution.

Server tools execute on Anthropic's infrastructure inside a single round trip, and the framework has nothing to call on the device. He turns them on per model with `serverTools:`:

```swift
let model = ClaudeLanguageModel(
  name: .sonnet5,
  auth: auth,
  serverTools: [
    .webSearch(maxUses: 5),
    .codeExecution,
  ]
)
```

This configuration enables web search with `maxUses` set to 5, plus code execution. Web fetch is available as `.webFetch`. The resulting `model` is passed to a `LanguageModelSession` like any other.